**How to connect iMessage to a Claude Code session**

A channel is an MCP server that pushes events into a running Claude Code session. The iMessage channel reads your Messages database directly and sends Claude's replies through AppleScript. It runs only on macOS and needs no bot token or external service. Channels are in research preview, require claude.ai or Console API key authentication, and are unavailable on Amazon Bedrock, Google Cloud's Agent Platform, and Microsoft Foundry. Team and Enterprise organizations must enable them explicitly. The plugin also requires Bun.

1. Run `claude` and install the plugin at the Claude Code prompt:

   ```
   /plugin install imessage@claude-plugins-official
   ```

   Choose **Install for you (user scope)** to have it in all your projects, and wait for `Plugin is now active.`

2. Exit Claude Code and start it again with the channel flag:

   ```bash
   claude --channels plugin:imessage@claude-plugins-official
   ```

3. Grant database access. macOS protects `~/Library/Messages/chat.db`, so the first time the server reads it, a prompt appears naming whichever app launched Bun, such as Terminal, iTerm, or your IDE. Click **Allow**.

4. Start the plugin's MCP server with Full Disk Access by reconnecting it at the prompt:

   ```
   /mcp reconnect plugin:imessage:imessage
   ```

   The line `Reconnected to plugin:imessage:imessage` confirms that it started.

5. On any device signed into your Apple ID, open Messages and text yourself. The message reaches Claude immediately, since self-chat bypasses access control with no setup. Claude's first reply triggers a macOS Automation prompt asking whether your terminal can control Messages. Click **OK**.

Messages arrive only while the session is open. The reply text appears in Messages, while the terminal shows the tool call and a confirmation.